Activation is the first phase of Claude enablement in an organization, and its goal is to get every user to a first successful task with a connector (Claude's link to a tool such as Slack). Its methods include a curated first session per role, delivered as a one-pager or a distributed skill describing "your first 3 tasks" as, for example, a sales rep, PM or analyst. A champion, the team's internal power user, also demos the same task as a short prompt with no connectors and as a delegated task with connectors. 1:many training follows the Introduction to Claude Cowork curriculum.